`accumulate()` sits after `create_stream(params)` and before `.await` in the Anthropic Rust SDK, which is in beta. With it, a Claude API stream does two jobs: it returns events and it builds the message from them. Reading the events in a loop is optional. A program interested only in the finished text of a long reply, such as one allowing 64,000 tokens, can go straight to `final_message()`.

```rust
let params = MessageCreateParams::builder()
    .model(Model::ClaudeOpus5_6)
    .max_tokens(64_000)
    .messages([question])
    .build();
let stream = client.messages().create_stream(params).accumulate().await?;
let message = stream.final_message().await?;
```